**What counts as a skill during a scan**

A `README.md` sitting directly in `~/.agents/skills/` is passed over when an agent scans for skills, while the `pdf-processing` subdirectory beside it is picked up. The difference is that `pdf-processing` is a subdirectory holding `~/.agents/skills/pdf-processing/SKILL.md`. In Agent Skills discovery, the test applied inside a skills directory is whether a subdirectory has a file whose name is exactly `SKILL.md`.